**`provenance.type`: three exceptions to verified capture**

`provenance.type` names the exception when a Compliance API local session message (Claude Enterprise, sessions on users' machines) is not verified content:

| Type | Meaning |
| --- | --- |
| `content_unavailable` | The content cannot be returned; `content` is empty and `provenance.reason` says why. |
| `client_asserted` | Assistant history supplied by the client, with no matching captured response; authorship is unverified. |
| `synthetic_marker` | A record generated by the endpoint itself. |

In the common case, `provenance` is `null`, which means verified content captured by the Claude API.